Teams in an escape room ask a tablet for hints, and each hint is a separate Claude request. To review one game, the developer lines up trace timestamps against the booking calendar, which breaks down when four rooms run at once.

The Anthropic SDK's `conversation_id` option for OpenTelemetry links several calls into one conversation. The SDK writes the value to `gen_ai.conversation.id`, so all hints from a game carry a shared ID in the traces. It is unset by default and has no environment variable, which means she sets it in code, here in Python:

```python
game_client = client.with_options(
    open_telemetry={**client.open_telemetry, "conversation_id": "game_118"}
)
```

She picks a game number instead of the booker's name. The ID is exported in both content modes, `metadata_only` and `content`, so personal data and secrets must stay out of it. TypeScript, Java and PHP spell the option `conversationId`, and C# uses `ConversationId`.